A data engineer's nightly job downloads a file over an unreliable connection, and she wants to be sure the copy arrived whole. The file is one version of an eligibility list from the Claude API beta, which her platform can fetch because Anthropic has approved it for this. Only approved platforms can call these two endpoints:

```
GET /v1/user_profiles/eligibility_lists/{eligibility_list_id}
GET /v1/user_profiles/eligibility_lists/{eligibility_list_id}/content
```

The first, Get Eligibility List, reads one version of a list. The second, Download Eligibility List, downloads that version's file.

After downloading, her job makes two comparisons. It checks the copy's length against the version's `file.size_bytes`, and it checks the copy's SHA-256 hash against `file.sha256`. If either value differs, the job downloads the file again. A mismatch in just one of the two is enough to require the repeat.